**If Claude structured outputs are HIPAA eligible, does that protection extend to whatever I write in the schema?**

It doesn't. Structured outputs are HIPAA eligible, but protected health information (PHI) must stay out of JSON schema definitions. Keep it out of these four places:

* Property names
* `enum` values
* `const` values
* `pattern` regular expressions

The rule follows from how the Claude API handles schemas. It compiles each one into a grammar and caches that grammar apart from message content. Those cached schemas don't get the PHI protections that prompts and responses get.

Put PHI only in message content, meaning the prompts that you send and the responses that Claude returns. HIPAA safeguards protect it there.